An LLM gateway or proxy placed between Claude Code and the API can keep auto mode's server-side action checks from reaching a session. This setup is the most frequent reason Claude Code displays the notice that says it is changing auto mode to no longer charge for classifier requests but "this session isn't eligible." Read the notice for a gateway name, which Claude Code supplies whenever it can identify one.